A `tool_use` block is the content block that represents a tool call in a Claude Messages API response. It carries an `id` for the call, the tool's `name`, and the `input` to pass. The response containing it reports `stop_reason: "tool_use"`. Here is a call to a `get_weather` tool for San Francisco:

```json
{
  "type": "tool_use",
  "id": "toolu_01T1x1fJ34qAmk2tNTrN7Up6",
  "name": "get_weather",
  "input": { "city": "San Francisco" }
}
```